What an assistant can see in Rally is bounded by what the user's own account is authorized to view, according to the plugin's listing in the Claude marketplace. Existing Rally permissions apply to all access, and that access covers things such as the participant pool, studies, recorded transcripts and survey responses. The listing that makes this claim belongs to Rally's MCP server, rally-mcp.